Running a piece twice with one seed value must give identical output, and an animated piece must be optimized for real time and execute smoothly. Those two technical demands are labeled Reproducibility and Performance. Three aesthetic ones sit beside them: keeping hierarchy and flow despite randomness (Composition), choosing palettes thoughtfully instead of using random RGB values (Color Harmony), and pairing complexity free of visual noise with order free of rigidity (Balance). Together the five form the craftsmanship checklist of the algorithmic-art skill, which guides Claude in making p5.js generative art and lives in the anthropics/skills GitHub repository.